**The end-of-session update in the memory tool's multisession pattern**

The end-of-session update is the third step of the multisession software development pattern for the Claude API's memory tool. Before closing, a session writes to the progress log, a memory file of done and upcoming work, stating what it completed and what remains. The next session thus gets an accurate starting point. That next session begins by reading the memory files, which brings back the project state with no need to explore the code base again or retrace earlier decisions.